# Troubleshooting Entry: Swahili Replies Read Stiffly

**What was reported.** A travel app calls Claude Haiku 5.5 through the Messages API on the Claude API. Reviewers approve of its French answers but find the Swahili ones awkward.

**Step 1: Improve the prompt.** General prompt engineering techniques raise the quality of multilingual output, so they are a sound first move. State the output language in the system prompt, submit text in its native script instead of transliteration, and ask for native-sounding phrasing. This Python SDK call shows the idea on Claude Opus 5.6, a candidate for Step 3:

```python
import anthropic

client = anthropic.Anthropic()

message = client.messages.create(
    model="claude-opus-5-6",
    max_tokens=1024,
    system="Always respond in Swahili. Use idiomatic speech as if you were a native speaker.",
    messages=[{"role": "user", "content": "How do I change my booking?"}],
)

print(message.content)
```

**Step 2: Measure instead of guessing.** Define success criteria and build evaluations. General evaluation methods apply here: measure output quality in each language the app supports, so that Swahili has its own results apart from French.

**Step 3: Reconsider the tier.** Picking a model tier for multilingual work means weighing quality against cost and latency, and comparing tiers shows where that balance falls.

**Benchmark context.** On zero-shot Global-MMLU, a 42-language extension of the MMLU test set, Claude Haiku 5.5 scores 97.7% of its own English result in French and 94.0% in Swahili, using adaptive thinking at the `max` effort level. These percentages compare languages within one model and should not be used to rank models. Differences under about 1 percentage point are measurement noise.